**Clearing the Needs certificate badge on an MCP tunnel**

A **Needs certificate** badge beside a tunnel's name in the Claude Console remains until a certificate is registered for that tunnel. With the manual Docker Compose install of Claude Platform's MCP tunnels, which are in research preview, the file to register is the CA certificate you generated, `data/ca.crt`. It can be pasted as text (shown by `cat data/ca.crt`) or uploaded, and the upload takes `.pem`, `.crt` or `.cer`. Open the tunnel detail page, scroll to **Certificates**, and click **Add certificate**.